Someone who wants Claude to analyze organic social content, publish posts, answer comments and reviews, or update videos and listings can add a marketplace connector built for those jobs. That connector covers Google Business Profile, Threads, LinkedIn, YouTube, TikTok, Facebook and Instagram, and it appears in the Claude marketplace under the name Windsor.ai for Social Media.